Workspaces are a boundary for Claude's prompt cache on some platforms and not on others. Prompt caching stores prompt prefixes for reuse, and on the Claude API, Claude Platform on AWS and Microsoft Foundry each workspace builds its own cache, even inside a single organization. Amazon Bedrock and Claude Models on Google Cloud (Google managed) draw the line differently: caches there are isolated by organization only.